A team lead joining a project wants to see at a glance how many warning rules exist and how many are switched on, and then look at each one more closely.

Running `/hookify:list`, a command of the hookify plugin in Anthropic's claude-plugins-official repository, provides both views. Claude is told to present a table headed "Configured Hookify Rules" with the columns Name, Enabled, Event, Pattern and File, followed by a total such as `**Total**: 3 rules (2 enabled, 1 disabled)`. A brief preview of each rule comes next, giving its event, pattern, message, status and file path:

```
### warn-dangerous-rm
**Event**: bash
**Pattern**: `rm\s+-rf`
**Message**: "⚠️ **Dangerous rm command detected!** This command could delete..."

**Status**: ✅ Active
**File**: .claude/hookify.dangerous-rm.local.md
```